**Q: My director asked what we'd actually gain from having Claude turn our spreadsheets into charts and slides. We already have the numbers, so how do I explain it to her?**

Tell her that the program data already contains compelling impact stories, and a visualization suite brings them to the surface. A suite here means a set of outputs such as an Excel dashboard and a PowerPoint presentation that Claude creates from your data.

The benefit shows up differently for three groups. Board members get formats they can understand at a glance, donors get something they find inspiring, and funders see evidence of your organization's capacity. Before finalizing the files, identify which audience is primary and emphasize the metrics that match its priorities.